**Q: I'm new to Claude Managed Agents. How can my agent remember things from one session to the next?**

Use a memory store. According to the `cma-primitives.md` inventory in Anthropic's launch-your-agent repository, memory stores are workspace-scoped collections of text documents that survive across sessions. A session is one running instance of an agent, and without a memory store every session starts fresh.

You create a store with a `name` and a `description`. Write the description with care, because it is shown to the agent. The new store gets an ID prefixed `memstore_…`. To load it with starting content, call `memories.create` with a `path` and the `content` for each document.